A number belongs in a field of an alternatives brief only if the system that supplied it labeled it as that field. When the system replies in prose and does not hold the requested field, its own wording is quoted, and no figure is derived from that wording. Claude is given this instruction for inline reads, the ones it completes itself when a subagent dispatch has not delivered, by the alts-brief skill in Anthropic's Claude for Financial Advisors plugin.